**The `workspace_…` and `enterprise_…` pairing codes**

On Slack Enterprise Grid, Claude Tag pairing offers two codes. When a Slack Org Owner or Org Admin sends `@Claude connect`, the reply carries both: `workspace_…` pairs one workspace, and `enterprise_…` pairs the whole grid. One-to-one direct messages with Claude Tag work only for people whose home workspace is paired, so pair the grid if DMs should work for everyone.